Letting a user see their own video and pick a camera in the Zoom Video SDK for Windows involves six methods. A preview begins with `startVideoCanvasPreview(hwnd, aspect, resolution)` and finishes with `stopVideoCanvasPreview(hwnd)`, where `hwnd` names a window handle. The available cameras come from `getCameraList()` and their number from `getNumberOfCameras()`. Changing the device uses `switchCamera(deviceId)`, and turning the output uses `rotateMyVideo(rotation)`. Per the Windows API reference in the Zoom plugin of Anthropic's knowledge-work-plugins repository, all six belong to `IZoomVideoSDKVideoHelper`.

```
getCameraList()         → IVideoSDKVector<IZoomVideoSDKCameraDevice*>*
getNumberOfCameras()    → uint32_t
switchCamera(deviceId)  → bool
rotateMyVideo(rotation) → bool
```